Code w/ Claude 2026 Tokyo ran its sessions primarily in English. Some sessions were given in Japanese, and the agenda marked which ones those were. Live simultaneous interpretation was available in both directions throughout the event, from English into Japanese and from Japanese into English. Office hours at the Tokyo event were held in English.